Prefill, where a request supplies an assistant message as the final entry of `messages`, doesn't work with Claude Haiku 5.5. The Claude API returns an error for such a request, and this is one of the breaking changes from Claude Haiku 4.5. To make the request valid, the `messages` array has to end with a user turn. Code migrated from Claude Haiku 4.5 that appends a trailing assistant message must drop it.